A technical writer sharpens the one-paragraph summary of the privacy plugin, saves the file, and wonders whether the job is finished.

It is only half done. In `anthropics/claude-for-legal`, a first-party plugin's details appear in two places: its entry in the marketplace manifest, `marketplace.json`, and the plugin's own manifest, `.claude-plugin/plugin.json`. The repository's `CLAUDE.md` says three fields should match between them field for field: `name`, `description` and `author`.

If she edited the description in the `.claude-plugin/plugin.json` of `privacy-legal`, she makes the same edit in that plugin's entry in `.claude-plugin/marketplace.json`. Had she started in the marketplace file, she would copy the change into `plugin.json` instead. The convention is stated for first-party plugins, the twelve that sit outside `external_plugins/`.